The Blender connector for Claude takes two setup steps that are done once and one step that repeats. First, add the connector in Claude Desktop. Second, install an add-on inside Blender so that Blender and Claude can communicate. Once both are in place, you still have to start the connection from inside Blender each time you work.